**Create, review, merge: three tools or one for a Managed Agents coding agent?**

One. For custom tools in Claude Managed Agents (beta), consolidate related operations rather than defining `create_pr`, `review_pr` and `merge_pr` separately. Define a single pull request tool and give it an `action` parameter that says which operation to perform. Fewer, more capable tools reduce ambiguity when Claude selects a tool, and they make the overall tool surface easier for Claude to navigate. Since the merged tool does more, use its description to explain what the `action` parameter means and how it affects behavior; complex tools warrant more than the usual three to four sentences.